**Q: What sorts of contract terms does the Legal plugin treat as serious enough to escalate?**

The `/review-contract` skill, in the Legal plugin of Anthropic's knowledge-work-plugins repository, lists six examples of RED (Escalate) deviations, the tier that needs senior counsel, outside counsel, or a business decision-maker:

1. Uncapped liability, or no limitation of liability clause at all.
2. Broad unilateral indemnification with no cap.
3. An IP assignment that covers pre-existing IP.
4. No DPA (Data Processing Agreement or Addendum) offered when personal data is processed.
5. Unreasonable non-compete or exclusivity provisions.
6. Governing law in a problematic jurisdiction combined with mandatory arbitration.

For comparison, governing law in a jurisdiction that is acceptable but merely not preferred is one of the skill's YELLOW (Negotiate) examples.